**The same query arriving more than once at a custom search server**

A search server that times out, returns `429`, or returns a 5xx status may see an identical query again shortly afterward. Claude Desktop 20.10192.0 and later can repeat the search as many as two additional times inside a 30-second window, so one search can produce up to three requests. This behavior applies to Claude Desktop on third-party (3P) when the built-in `websearch` server is set to `provider: "custom"` and sends its requests to `customUrl`.